**`RunTimeHours` in Infor M3**

`RunTimeHours` is an Infor M3 field whose name is misleading: the Claude for Manufacturing plugin's ERP connector file states that it is not hours, and the plugin's skills never use it. For operation times they read `SetupTime`, `RunTime`, `UsedLaborSetupTime` and `UsedLaborRunTime` instead. Those four values are interpreted in the time unit that the plant profile records for M3 under its `### ERP scope` heading.